# Worked Example: Companies and Employees Under the k12-teacher-skills CLA

This hypothetical applies the Individual Contributor License Agreement (CLA) v2.2 of Anthropic's k12-teacher-skills project to a corporate group.

**Who is the Contributor?** Company A, the copyright owner, makes a Contribution. Company B owns exactly 50% of A's outstanding shares. "You" in the agreement is the copyright owner or a legal entity it has authorized, and a contributing entity is counted together with entities that control it, are controlled by it, or are under common control with it. Ownership of 50% or more is one meaning of "control", so A and B are a single Contributor. A 40% holder fails that test but could still qualify through beneficial ownership of A, or through direct or indirect power, by contract or otherwise, to cause A's direction or management.

**Which patents are licensed?** Under section 3, A gives Anthropic and recipients of its distributed software a perpetual, worldwide, non-exclusive, no-charge, royalty-free patent license, irrevocable except as section 3 states, to make, have made, use, offer to sell, sell, import and otherwise transfer the Work (Anthropic's owned or managed products). Only claims that A can license, and that the Contribution necessarily infringes alone or combined with the Work it was submitted to, are reached.

**What if someone sues?** Company C files a counterclaim alleging that the Work constitutes contributory patent infringement. Counterclaims and cross-claims count as patent litigation, so any patent licenses granted to C under the agreement for that Work end on the filing date.

**What about an employee of A?** Signing individually, she represents under section 4 that she is legally entitled to grant the license. If A has rights covering her Contributions, she also represents that A gave permission to contribute on its behalf, waived those rights, or executed a separate Corporate CLA with Anthropic.